**Meeting-bot architecture in the Zoom plugin**

The architecture in the Zoom plugin's meeting-bots guide has three parts: the Zoom meeting, a bot and an AI pipeline. The bot runs on Linux with the Zoom Meeting SDK and exchanges data with the meeting in both directions. It receives raw audio and raw video, then passes that media on to the AI pipeline, which performs transcription and analysis. The Zoom plugin is a partner-built Claude plugin in anthropics/knowledge-work-plugins.